**I assumed Claude Desktop encrypts everything it saves locally, so a stolen laptop wouldn't expose chats. Is that right for the 3P setup?**

No. Claude Desktop on third-party (3P) doesn't encrypt conversations or settings on disk. It also doesn't encrypt the locally applied configuration, apart from the API keys in it. On Windows and Linux two more items stay unencrypted: the user's sign-ins to plugin servers, and secret plugin settings entered in **Code**.

For all of those files, protection at rest comes from the device's full-disk encryption, such as FileVault or BitLocker. If a lost or stolen laptop is the scenario you care about, check that full-disk encryption is turned on, because the app adds no encryption of its own to those files.